To give a street-food festival's vendor bot a single forecast function, Amara had to package it in a small server object. The Claude Agent SDK examples expose a custom tool through an SDK MCP server like this:

```python
mcp_servers={
    "weather": create_sdk_mcp_server("weather", "1.0", tools=[get_weather])
},
```

```typescript
mcpServers: {
  weather: createSdkMcpServer({ name: "weather", version: "1.0", tools: [getWeather] })
}
```

She asks how to recreate that wrapper in Claude Managed Agents (beta), and the answer is to delete it. The ported tool appears directly in the agent's `tools` list as `{"type": "custom", ...}`, with its `name`, `description` and a JSON Schema under `input_schema`. There is no server name or server version to carry over for it.

Automatic dispatch disappears along with the wrapper. Amara's client watches for `agent.custom_tool_use` events, runs the function, and answers with a `user.custom_tool_result` event.